# Bundle Domains in Claude Tag: Reading, Changing and Deleting One

In Anthropic's beta Organization API, a Claude Tag Bundle carries a name, a description and instructions, along with Plugins, GitHub repositories, credentials and domains. A Bundle Domain is one of those domain entries: it allows or blocks requests in the sessions that can use the Bundle. Three endpoints act on a single Bundle Domain, and they share one path that differs only by HTTP method.

```
GET    /v1/organizations/claude_tag/bundles/{bundle_id}/domains/{domain_id}
POST   /v1/organizations/claude_tag/bundles/{bundle_id}/domains/{domain_id}
DELETE /v1/organizations/claude_tag/bundles/{bundle_id}/domains/{domain_id}
```

The `GET` form is Get Bundle Domain. It returns the one Bundle Domain named by `domain_id`.

The `POST` form is Update Bundle Domain. An updated Bundle Domain keeps its identifier, so the same `domain_id` refers to it before and after the change. The update is partial: any field that the request leaves out stays as it was, and this holds for the fields inside `match` as well. One kind of change carries an extra requirement. A request that changes `action` must also send `ports`, `methods`, and `path_patterns`, so those three fields cannot be omitted from it.

The `DELETE` form is Delete Bundle Domain. Deleting an entry does not by itself settle what happens to the traffic it governed. Requests that the Bundle Domain allowed or blocked are afterwards decided by whatever else covers them. A request that was blocked by the deleted entry is therefore not necessarily allowed, and a request that was allowed by it is not necessarily blocked; the outcome in both cases depends on what remains.